**Listed in the request but absent from Claude's context**

Some tools appear in a Claude API request without Claude seeing them yet, because they enter its context only once something refers to them. Thinking produced so far by a model like Claude Fable 5.1 isn't reasoning about such a tool. The prefix check, which compares `system`, `tools`, and earlier messages for models with preserved thinking, therefore doesn't treat it as a change. Two conditions must both hold: the tool is marked `defer_loading: true`, and nothing has referred to it.